An access token that lacks the `org:admin` scope gets 404 from the beta IP allowlist endpoints of the Claude Admin API. So do a missing beta header, a credential of the wrong kind for the organization type, an individual Claude Console account, and an organization unable to use the endpoints. Missing permissions elsewhere, namely an Enterprise Admin API key without the scope or a linked account whose role can't manage the allowlist, produce 403. A credential that is absent, invalid, workspace-scoped, or made for a parent organization and not in one of its organizations produces 401.